**Q: I'm signing upload URLs for a Claude connector. What should the signature cover, and do I list `Content-Length` in the target's headers?**

If the URL's signature can cover headers, have it cover `Content-Length` and a write-once condition, as headers and not in the query. Pick a condition that your storage enforces, such as `If-None-Match: *`.

In the upload target that you return under the experimental `io.modelcontextprotocol/files` MCP extension, list the condition in `headers` and leave `Content-Length` out. When the target has no `form` field, Claude sets `Content-Length` to the file's `size`.

```json
{
  "fileId": "file-1",
  "url": "https://upload.example.com/u/01JD3V7K2M?sig=...",
  "headers": { "Content-Type": "application/pdf", "If-None-Match": "*" },
  "credentials": "omit"
}
```